**When Anthropic talks about the "stack" that legal work runs on, what is it counting?**

In its guide "Claude for the legal industry", Anthropic describes the stack as broad and names five kinds of system: contract lifecycle systems, research platforms, document management, e-discovery and data rooms. It also includes a layer that is particular to each firm, namely the firm-specific precedents and house style that sit on top of those systems. Anthropic says that Claude connects to all of it through three building blocks, which are MCP connectors, practice-area plugins and an open-source ecosystem.